To record which Claude API request failed and with what HTTP status, Go code needs two values from the error. The Go SDK places both on the `*anthropic.Error` that it returns for non-2xx responses: the request identifier is in `RequestID` and the status is in `StatusCode`. They become reachable once the error is unwrapped:

```go
var apierr *anthropic.Error
if errors.As(err, &apierr) {
    // apierr.StatusCode and apierr.RequestID are available here
}
```